**Which keys can't I remap in Claude Code?**

*Terse version: which shortcuts are off limits in `~/.claude/keybindings.json`?*

Seven shortcuts are reserved in Claude Code and cannot be rebound through the keybindings file. Ctrl+C is hardcoded as interrupt/cancel, and Ctrl+D is hardcoded as exit. Ctrl+M, Ctrl+[ and Ctrl+I are out because Claude Code receives them as Enter, Escape and Tab (for Ctrl+[ in terminals using the Kitty keyboard protocol, from v2.1.242). Ctrl+H sends the ASCII backspace byte. Caps Lock completes the list for a different reason: it is never delivered to terminal applications, so Claude Code cannot see it. A conflict with a reserved shortcut produces a warning in the debug log, which you can read by starting Claude Code with `--debug`.